The fixture scheduler for an amateur football league runs in Java on a Claude model released before 4.6, and nobody plans to upgrade it mid-season. Pitch clashes keep slipping through, so the volunteer who maintains it wants Claude to reason before proposing a calendar.

For models older than 4.6, the Claude API Java SDK enables thinking with a fixed budget: a token count passed through `ThinkingConfigEnabled`. The number has two limits. It must be 1024 or more, and it must be smaller than `maxTokens`.

```java
MessageCreateParams params = MessageCreateParams.builder()
    .model(olderModelId)
    .maxTokens(16000L)
    .thinking(ThinkingConfigEnabled.builder().budgetTokens(6000).build())
    .addUserMessage("Schedule eight teams on two pitches over seven Saturdays.")
    .build();
```

This form does not carry over to newer models. It is deprecated on Opus 4.6 and Sonnet 4.6, and returns a 400 on Opus 4.7+, Sonnet 5+, and Fable and Mythos 5, 5.1 and 5.2, which use adaptive thinking.